Before giving a freelance designer access to his agency's agents through a chat connector, Marcus asks how much that one secret string would open up.

For the TypeScript MCP server for Claude Managed Agents (anthropics/claude-quickstarts), the answer without an allowlist is the whole workspace. The server's Anthropic credentials can see every agent and every session there. The caller of the tools is a model, and whoever holds the bearer token can talk to that model. With no allowlist set:

- `list_agents` enumerates the agents.
- `get_agent` returns their full system prompts and tool configs.
- `create_session` runs any of them on Marcus's bill.
- Any `session_id` the caller learns or guesses can be read, messaged, interrupted or archived.

To limit the designer's reach, Marcus names the permitted agents in the `ALLOWED_AGENT_IDS` setting before he shares the token.